A partial response, in Claude API streaming, is the content an application holds when the stream is interrupted before the message is complete. That content may be incomplete, for example a paragraph that breaks off in the middle. Code that consumes a stream, such as a TypeScript loop over `client.messages.stream()`, has to handle this case and cannot assume that whatever text it has collected is the whole reply. A message that does complete is marked by the `message_stop` event, which fires once at the end.